**Tracing Claude on Amazon Bedrock, Google Vertex AI or Microsoft Foundry**

An application that calls Claude through Amazon Bedrock, Google Vertex AI or Microsoft Foundry can trace the client side with OpenTelemetry, since the spans that the Claude SDK emits in your process work on all three, as they do on the Claude API. The view inside the request, such as each model run or context compaction, is missing on those three platforms. That view comes from the server-side API spans, which only the Claude API provides. As of October 13, 2026, each half was a beta feature.